# Worked example: who is chatting in one claude.ai project?

An administrator of a Claude Enterprise organization wants the most active members of a single claude.ai project during February 2026. List User Activity, `GET /v1/organizations/analytics/users` in the Claude API's beta organization analytics, reports metrics per user (sorted by email address by default, with cursor pagination) and can be scoped to a project. The key has the `read:analytics` scope.

```http
GET /v1/organizations/analytics/users?starting_date=2026-02-01&ending_date=2026-03-01&filter[]=project_id:{project_id}&order_by=chat_metrics.message_count
```

Here `{project_id}` is the tagged project id, which begins with `claude_proj_`. To look at particular people, the administrator can add `filter[]=user_id:{user_id}` entries with tagged ids beginning `user_`. Narrowing by team is not possible in this request. An `rbac_group_id` filter (a tagged `rbac_group_...` id or a bare UUID, matching whoever held the group during each covered UTC day) cannot accompany `project_id`, and neither can `group_by[]`.

**Reading the rows.** Each member's row now covers only their claude.ai chat activity inside the project. Two details affect interpretation:

- Everything under `chat_cowork_unified_metrics.sessions` reads 0. That says nothing about the member, because sessions are not measured per project.
- On a day when a member sent a chat message in Chat and Cowork unified, all of their project activity for that day lands in `chat_cowork_unified_metrics.chat` rather than `chat_metrics`. A low `chat_metrics.message_count` can therefore hide an active member.

**Sorting.** Under a project filter, only three metrics can be sorted on: `chat_metrics.message_count`, `chat_cowork_unified_metrics.chat.message_count` and `last_activity_date`. The second requires that Chat and Cowork unified be available, and the third requires `starting_date`, which this request has.